Course design raises three questions: which content is essential, what journey learners will follow, and how to state objectives that can be measured. Educators can approach each of them with the 4Ds, meaning Delegation, Description, Discernment, and Diligence from the AI Fluency Framework. The Claude Academy course that teaches this application is "AI Fluency for educators".